Loading a skill in Claude for Financial Advisors brings in the shared passages it names from `partials/`, but no provider-specific notes come along at that point. Those notes wait until a skill reads the provider, displays a source it cited, or presents what it offers after being connected. Outside those three cases they stay unread. The directory that behaves this way is `providers/`.